**Checking my understanding of the Zoom plugin's Unreal flow: wrapper events come from the Unreal Wrapper, and native callbacks come from the Meeting SDK Core. Right?**

Yes. In the reference flow for a Zoom Meeting SDK integration in Unreal, the partner-built Zoom plugin for Claude (anthropics/knowledge-work-plugins) attaches one signal to each of the four stages. Player actions feed into Unreal Gameplay/UI. The Unreal Wrapper, which adapts SDK methods for Blueprint and C++, produces wrapper events. Native callbacks are produced by the Meeting SDK Core. The last stage, Zoom services, produces meeting state. Of the four signals, player actions are the one drawn as an input; the other three come out of their stages.